The error log of a furniture retailer's catalog-import tool fills with 400 responses. Each one follows the same pattern: the server blocks a command, and a retry helper the developer wrote sends an approval in the hope of pushing the command through.

Claude Managed Agents rejects these approvals by design. Under the `auto` permission policy the server evaluates each tool call, and a denial it makes cannot be reversed by the client. Tool-use events such as `agent.tool_use` carry `evaluated_permission`, the outcome of the permission check: `"allow"`, `"ask"` or `"deny"`. A `user.tool_confirmation` event is accepted only when that value is `"ask"`. One sent for any other event, an `auto` denial included, returns a 400.

The helper should read the field and confirm only `"ask"` events. If staff want to decide on a tool's calls themselves, that tool's policy should be `always_ask`, which pauses each call for approval.